**Q: Our OpenTelemetry collector wants a bearer token. How do I get Claude Desktop on 3P to send one with its telemetry?**

One way is the `otlpHeadersHelper` key. In Claude Desktop on third-party (3P), set it to the full path of a script on the device. The script prints the headers as a JSON object, for example:

```json
{"Authorization":"Bearer <token>"}
```

The other key for credentials is `otlpAuthMode`. Setting it to `inference-credential` sends the user's own inference bearer token, and that suits only a collector you operate.

Don't reach for `otlpHeaders`, despite its name. The app treats that key as routing settings rather than a credential and doesn't encrypt its value on the device.